**Q: I'd like Claude Code to stay inside the project folder rather than read files elsewhere on a developer's laptop. Is there an admin switch for that?**

Use **Block reads outside working directories** in the Enterprise Admin Console. It's on the **Capabilities** page under **Organization settings > Desktop 3P**, and Claude Code in the terminal follows it.

The setting treats file tools and shell commands differently. Claude's file tools can't read files outside the session's working directories. For a Bash command that names a path outside those directories, Claude Code asks before running it. File tool reads are blocked outright, while those Bash commands go to a prompt.